Diego is building an internal admin dashboard with "Next" and "Previous" buttons over a table of organization invitations. He had planned to send page numbers, as he does with his own database, and wonders how the Claude API expects him to move through the list.

The List Invites endpoint, `GET /v1/organizations/invites`, pages with cursors. A cursor is the ID of an object that marks a position in the list. The `after_id` parameter takes such an ID and returns the page of results immediately after that object. The `before_id` parameter returns the page immediately before it. Diego's "Next" button therefore sends an invite ID:

```bash
curl "https://api.anthropic.com/v1/organizations/invites?after_id=invite_015gWxCN9Hfg2QhZwTK7Mdeu" \
    -H 'anthropic-version: 2026-10-21' \
    -H "Authorization: Bearer $ANTHROPIC_API_KEY"
```

His "Previous" button makes the same call with `before_id` in place of `after_id`.